FDA Regulatory Pathway and Study Design Recommendations are two parts of the research summary template in the clinical-trial-protocol-skill from Anthropic's anthropics/life-sciences repository. The first gives a recommended pathway, such as 510(k), PMA, De Novo, IND, NDA or BLA, along with the regulatory basis (the rationale for choosing it) and key requirements. The second gives a suggested study type, such as RCT or single-arm, a phase recommendation, primary endpoint suggestions based on similar trials, and preliminary sample size considerations.